Two questions often remain after Claude's first pass on an earnings report. The first is whether management said anything on the call that should move a specific cell, for example whether an out-year gross margin looks too aggressive. The second is where the actual figure landed against the user's forecast, which is a question for Claude Cowork. Both are handled as follow-up prompts that continue the conversation.